**I see two AWS names. Which one supports agent configurations?**

*We're an AWS shop, and I've come across both "Amazon Bedrock" and "Claude Platform on AWS". I'd guessed that Claude Managed Agents would be on one of them at most.*

Both support it. Agent configurations, the reusable, versioned agent definitions in Claude Managed Agents, are available in beta on four platforms:

- Claude API
- Amazon Bedrock
- Claude Platform on AWS
- Claude Models on Google Cloud (Anthropic managed)

One caution applies if you choose Amazon Bedrock: some parts of defining an agent work differently there. Read the "Claude Managed Agents for Amazon Bedrock" guide before assuming that a setup written for the Claude API carries over unchanged.